Duplicate actions in a Zoom Meeting SDK app on Windows are avoided by making callback, promise and event handlers idempotent, so that a repeated call does not repeat the action. The app should also tie each meeting or session state change to the participant's identity and role, and it should deal explicitly with reconnects and waiting-room transitions. These three checks make up the event and state handling step of the Zoom plugin's "Meeting SDK Windows 5-Minute Preflight Runbook", written for use with Claude.